**We built a wrapper that subclasses something undocumented inside the `anthropic` Python package. It has no leading underscore, so we're safe until the next major release, right?**

That assumption doesn't hold. The Anthropic Python SDK's versioning policy allows a minor release to make backward-incompatible changes to library internals that are technically public but not intended or documented for external use. Being reachable from your code doesn't give a class stability, so your wrapper can break on a minor upgrade with no major version bump to warn you. The SDK generally follows SemVer, and this is one of its three stated exceptions. Where you can, rebuild the wrapper on documented interfaces such as the `Anthropic` client, and retest it on each minor upgrade until then.